# How to handle a long-running tool call with the wait tool in the Claude beta Messages API

Anthropic's beta Messages API (`POST /v1/messages`) includes a wait tool, type `BetaWaitTool20261101`, among the members of `BetaToolUnion`. The model calls it when nothing is left for it to do until a tool call that is still running produces a result. These steps follow one conversation.

1. **Declare the tool at the start.** Put the wait tool in `tools` from the first request of the conversation, so that the tool list does not change midway. The declaration becomes mandatory once `messages` holds a `tool_result` whose `status` is `running`, or a later result for that same call.

2. **Receive the `wait` call.** The API does not wait. Your application holds the pause and decides when the conversation continues.

3. **Choose the moment to send again.** Send the next request when a result is ready. Send it also when a time limit has passed, which is either any `timeout_seconds` in the input of the `wait` call or your own `max_wait_seconds`.

4. **Answer the `wait` call.** In that next request, the `wait` call gets a `tool_result` of its own.

5. **Deliver what is ready.** Each finished result goes in the same request as a `tool_result` that carries the `tool_use_id` of the call it belongs to.

Suppose one slow call was reported as `running` and the model then called `wait`. When the slow call finishes, the follow-up request contains two `tool_result` blocks: one answers `wait`, and the other delivers the finished output under the slow call's `tool_use_id`.